**Image Upscaler plugin for Claude: what's actually in it?**

Two components, as shown under "What's included" on its Claude marketplace listing. The first is Megascenes Upscale, which connects to megascenes.com. The second is named `image-upscaler`, and its description says to use it whenever a person asks for an image to be upscaled, enlarged, enhanced, sharpened or made higher resolution, for print or a large screen. The names are easy to mix up: Image Upscaler is the plugin as a whole, while `image-upscaler`, in lowercase with a hyphen, is one of its two parts. The plugin's stated purpose is taking an image from your MegaScenes library to 2x or 4x.